Every few weeks, someone at a company that sells scheduling software to dental clinics opens the Claude Console and adds access for another build job by hand. Nobody can say later who changed what, and the team wishes the setup lived in a repository like the rest of its infrastructure.

The Admin API on Claude Platform covers this. It lets code create and manage Workload Identity Federation (WIF) resources, the settings through which a workload trades its own identity token for an Anthropic access token. Three resource types are covered: service accounts, federation issuers and federation rules. The endpoints sit under the `/v1/organizations` path prefix, the same prefix the rest of the Admin API uses.

With them, the team can keep its federation configuration in infrastructure as code, provision it from CI, and reproduce it in another organization without repeating the Console clicks. Each request needs an OAuth bearer token with the `org:admin` scope.